A Go developer builds a recipe-planning service whose agent remembers each household's preferences. A shell script starts a fresh container for every job. Jobs that use saved preferences keep failing, and the container prints `the work item carried no sessions token`.

This is Claude Managed Agents (beta) on a self-hosted environment, with memory stores attached to the sessions. The SDK's environment worker needs a per-session `secret` that comes with the work item, and this log line means the secret never reached it, so the work item fails. The Go SDK names the same condition `ErrSessionMemoryNoToken`.

Two causes produce it. Memory on self-hosted environments may not be enabled for the organization, or the spawn script may not have forwarded the secret into the sandbox. With a container-per-job script like this one, the developer can check the second cause directly: does the script pass `ANTHROPIC_WORK_SECRET` through?